Once a ski-resort concierge bot has fetched lift statuses through its tool on the Claude API, the developer wants Claude to mention closed lifts before open ones. She has been gluing that request onto the lift data and is looking for a proper home for it.

Two places outside the tool result are available. One is a `user` turn that comes after the `tool_result` block, which is the block that returns the lift data to Claude. The other is a mid-conversation system message, an option only on supported models, so she needs to check her model before relying on it.

The move matters because Claude is trained to treat instructions inside tool results as potentially untrusted third-party content. Left there, her request may lead Claude to refuse to act or to ask the skier for confirmation. The `tool_result` itself should hold only the lift statuses.